An engineer at a hiking-gear rental company is writing a message to the organization's Owner, who has to retire the entry for the early link between Claude and the rental ledger. The Owner hasn't followed the project, so the wording needs to leave no room for a wrong click.

When a Claude Enterprise MCP tunnel marked "This is a beta tunnel" is replaced, the old tunnel is archived after its installs are stopped, and archiving is permanent. The message should spell out the old domain, ask the Owner to open the tunnel with that domain, and then ask them to select **Archive** in its three-dot menu.

It can also say that no token work comes first, since the old tunnel has no connect or setup tokens to revoke. Deleting the old credentials follows the archive.